Compliance API support for scheduled tasks does not extend to the tasks themselves. No endpoint lists scheduled tasks, none retrieves a single task, and none deletes one. What a Claude Enterprise organization can reach are sessions: the remote session list returns cloud runs of Cowork scheduled tasks, and the remote session endpoints return their transcripts. Those session endpoints are read-only, so they cannot delete the sessions either.